`IClosedCaptionController`, the caption controller in the Zoom Meeting SDK for Windows, appears with six methods in the captions guide of the partner-built Zoom plugin for Claude. One takes a pointer to an event listener, one takes a `bool`, two take an `int`, one takes a `const zchar_t*` string, and `StartLiveTranscription()` takes no arguments.

```
SetEvent(IClosedCaptionControllerEvent*)
EnableCaptions(bool)
StartLiveTranscription()
SetMeetingSpokenLanguage(int)
SetTranslationLanguage(int)
SendClosedCaption(const zchar_t*)
```